**Q: Updated Claude Code and now `npm run build` gets denied. I have a `Read(./**/build/**)` deny rule. Related?**

Likely, if you are on Claude Code 2.1.259. That version applied `Read()` deny rules to Bash arguments. As a result it denied `npm run build` under a `Read(./**/build/**)` rule in every mode, and it made `cd … && grep` commands prompt for permission even in auto mode.

Claude Code 2.1.260, released September 3, 2026, reverted that change. Run `claude --version`, and if it reports 2.1.259, move to 2.1.260 or later. The revert also means that you should not rely on the 2.1.259 behavior of checking `Read()` deny rules against Bash arguments, because 2.1.260 took it back out.